**Is `latest` a fixed alias once a plugin version exists?**

*Our release script for a Claude Enterprise plugin stores the word `latest` as the version it checked. A colleague says that tells us nothing a week later. Who's right?*

Your colleague is. In the Plugins API, `GET /v1/organizations/plugins/{plugin_id}/versions/{version}` returns a single plugin version, and `{version}` is either a version ID or the literal `latest`. The literal resolves to whichever version the plugin's `latest_version_id` identifies at the time of the request, so it can point at a different version after another upload. Store the `id` from the response instead.

The call needs an Enterprise Admin API key with the `read:plugins` scope. The API serves Claude Enterprise organizations only, excluding Claude Console organizations and those with HIPAA readiness enabled.